**I'm new to Claude and made a few test projects while learning. Can I remove them straight from the list of projects without opening each one?**

Yes, the "Projects" page (claude.ai/projects) lets you delete a classic project directly:

1. Locate the project on the "Projects" page.
2. Click the three dots ("..." button) in the upper right corner of the project.
3. Select "Delete" from the menu that appears.
4. Confirm in the pop-up by clicking "Yes, delete."

The deletion is permanent, so the project's chats, files, and instructions can't be restored. Archive any project you might need again. A project that is already archived must be unarchived before it can be deleted.